The `type` field of each hook in the `hooks/hooks.json` of `enterprise-devops`, the advanced Claude Code plugin example in the plugin-structure skill of Anthropic's plugin-dev plugin, takes one of two values. A hook with `"type": "command"` has a `command` field that runs a shell script. A hook with `"type": "prompt"` has a `prompt` field containing evaluation instructions in natural language. Hooks of both types set their own `timeout`. The prompt hook in that file reads:

```json
{
  "type": "prompt",
  "prompt": "Evaluate if this bash command is safe for production environment. Check for destructive operations, missing safeguards, and potential security issues. Commands should be idempotent and reversible.",
  "timeout": 20
}
```